**Which bucket prefix shows that EFS is working?**

*Staring at our storage console after sending test calls to Claude. What am I looking for, and what if there's nothing?*

When your platform holds the bucket for Enterprise Frontier Safeguards (EFS), look for new objects under either of these prefixes:

```
slab/
safeguards-data/slab/
```

New objects under one of them mean that the setup works. If none appear, go through the checks for your bucket type: there's one set for an Amazon S3 bucket and another for a Cloud Storage bucket. This test doesn't apply if another workspace already sends data to your bucket, or if the customer holds their own bucket. Those two cases use other checks.